When a router hands a conversation to a different Claude model, the earlier reasoning survives only if the receiving model reads thinking blocks from the producing one. One receiving model accepts reasoning from Claude Haiku 4.5, Claude Opus 4.8, Claude Sonnet 5 and their predecessors, yet cannot use anything written by Claude Sonnet 5.5, Claude Opus 5.5, Claude Opus 5, a Claude Mythos model or a Claude Fable model. That list belongs to Claude Haiku 5.5.